A freelance integrator built a Slack configuration tool for one client, an esports league, and reuses it for a second client, a podcast network. The code and the `anthropic-beta: experimental-claude-tag-2026-10-21` header are identical, but in the second organization nothing is found, not even the list of workspaces.

The difference may lie in the organization rather than the code. The Claude Tag API is a beta offered to Claude Enterprise organizations and to no others. Where it isn't enabled, every one of its endpoints responds with `404`, the same status that a missing beta header causes. Because the header is already being sent, the integrator's next step is to confirm with the podcast network that it is a Claude Enterprise organization. Editing IDs or retrying won't change the response while the API isn't enabled there.